**Comparison: fixed camera and multi-angle video in the QuickDesign CLI skill**

Rule 10 of the QuickDesign CLI skill, the `quickdesign` skill in the anthropics/claude-plugins-community repository, governs how Claude frames the segments of a UGC (user-generated content style) video. It contrasts two approaches.

| | Fixed camera | Multi-angle |
|---|---|---|
| Status | Default | Only on an explicit user request |
| Framing | Same framing and distance, avatar in roughly the same position in every segment | Cinematic cuts |
| What changes between segments | The avatar's hand position, gaze or expression | The angle or framing |
| Example trigger | None needed | "alternate angles each segment", "studio-style multi-cam UGC" |

The reasoning is that documentary-style UGC reads as one continuous camera point. The skill counts street interviews, kitchen demos, founder POV, customer testimonials and vlog-style clips in that category.

Four habits are listed as wrong defaults when nobody asked for them:
- moving from a mid-shot in segment 1 to over-shoulder in segment 2 and a close-up in segment 3
- prompting "Push in slowly on the speaker"
- prompting "Cut to product close-up on the punchline"
- giving each segment a reference image from the image-edit model `nano-banana-2` that shows the same person from a different angle

In the skill's words, these produce a "shot-by-Director-of-Photography" feel that destroys UGC authenticity.

When the user's wish is unclear, Claude does not guess. It calls the `AskUserQuestion` tool and offers Fixed camera, recommended for documentary UGC, or Multi-angle, described as cinematic cuts.